**Authentication errors in Claude Code**

Authentication errors are the group of Claude Code errors that mean Claude Code cannot prove who you are to the Claude API. `Not logged in · Please run /login` is one of them. To see which credential is currently active, run `/status`, which you can do at any time.